To find out which Claude model is replying to you in Claude Desktop on Claude for Government, or to move to another model, use the model picker. Anyone who uses the app on Claude for Government can check the current model there and select a different one from the models that their organization-assigned seat tier allows.